A Claude Cowork project can be created from an analytics working folder, the folder holding files such as a schema export or dbt models, a metrics library and a data dictionary. Creating the project keeps the team's naming conventions and its certified-metric list attached. This setup is recommended for analysts who field ad-hoc data questions regularly.